`streamStream()` in the Claude PHP SDK opens the live event stream of a Managed Agents session (beta namespace). When reconnecting, it is the first of three steps: open the stream, list the history, iterate the stream. The stream only delivers events that occur after it opens, so it must already be open and buffering while the history is read. The call uses a streaming Guzzle transporter, because PHP's default buffered PSR-18 client never returns for this open-ended stream.

```php
$streamingClient = new GuzzleHttp\Client(['stream' => true]);

$stream = $client->beta->sessions->events->streamStream(
    $session->id,
    requestOptions: ['transporter' => $streamingClient],
);
```